"If it parses, save it" was the acceptance rule in a food truck festival's fee calculator. Claude Sonnet 5.5 works out each vendor's fee from stall size and power needs and returns JSON, and the code never looks at why a response ended.

That check belongs before parsing. Each Claude API response carries a `stop_reason`, and the value `"max_tokens"` means the response reached the `max_tokens` limit, which thinking also counts toward. For Claude Sonnet 5.5 JSON answers, such a response counts as failed.

With structured outputs, the feature that makes response text match a JSON schema, the calculator should reject the response even if its text holds valid JSON, and retry. If the calculator instead asks for JSON in the prompt and extracts the last JSON value from the `text` blocks, the same test applies: a `stop_reason` of `"max_tokens"` marks the response as failed.